On her laptop, a Go developer tests a port authority's berth-schedule assistant against Claude on Microsoft Foundry with a key. The production team tells her that the deployed version will sign in through Microsoft Entra ID. She expects to maintain two separate integrations.

One package in the Anthropic Go SDK handles both: `github.com/anthropics/anthropic-sdk-go/v2/foundry`. The client comes from `foundry.NewClient(cfg)`, where `cfg` is a `foundry.ClientConfig` value. The config needs `Resource` and one form of authentication. With a key, she sets `APIKey`. For Microsoft Entra ID, she sets `AzureADTokenProvider` in its place.

Environment variables are an alternative to the config fields for the key and the resource, which is handy on the laptop:

```bash
export ANTHROPIC_FOUNDRY_API_KEY="your-api-key"
export ANTHROPIC_FOUNDRY_RESOURCE="your-resource"
```

The production build sets `AzureADTokenProvider` and `Resource` on the config and calls the same constructor.